**Q: I add a friendly "Here's the result" after each tool output so Claude has context. Good practice?**

Remove it. In the Claude Messages API, a text block placed immediately after a `tool_result` block (the block that returns a tool's output) is a common cause of empty responses with `stop_reason: "end_turn"`. The trailing text establishes a pattern of user input after every tool use, and ending the turn follows that pattern. Send a user message that holds only the result, as in this Python comparison:

```python
# Incorrect
{"role": "user", "content": [
    {"type": "tool_result", "tool_use_id": "toolu_123", "content": "6912"},
    {"type": "text", "text": "Here's the result"},
]}

# Correct
{"role": "user", "content": [
    {"type": "tool_result", "tool_use_id": "toolu_123", "content": "6912"}
]}
```